Every tool in a logistics company's warehouse agent follows a house naming style, such as `lookup_pallet` and `print_label`. When a developer adds a way for Claude to request shell commands, he plans to call it `run_shell` to match, and he is unsure which fields the definition needs.

Anthropic's bash tool on the Claude API lets Claude ask for commands that the application runs in its own shell session. Its definition has two required fields, `type` and `name`. The `type` selects the version, currently `bash_20250124`. The `name` is fixed and must be `bash`, so the house style cannot apply to this tool. The entry in the request's `tools` list looks like this:

```json
{"type": "bash_20250124", "name": "bash"}
```

Claude's calls to the tool then arrive in `tool_use` blocks carrying `"name": "bash"`.